Giving up some intelligence to gain speed and reduce cost is possible without changing Claude models, and doing so often works better than a switch. The control for this is effort, a parameter available on several Claude models rather than all of them. Its levels include `xhigh` and `max`. A developer sets it to the level recommended for the model, runs evals, and lets the results guide each adjustment.